A user whose NDA clears triage needs to see which checks were run and where the agreement goes next. The report therefore says that the playbook turned up no red flags, tabulates every playbook check with a pass or fail mark and the config section it comes from, and names one of two destinations: the standard NDA workflow in the team's CLM (contract lifecycle management system), or the approver listed in the config, for signature. This is the GREEN template that Claude fills in under the nda-review skill of Anthropic's commercial-legal plugin, in the claude-for-legal repository.